**Not missing an open question**

Olu volunteers as the webmaster for a neighbourhood library. He is reading a plan for a new feature and worries that a choice waiting for him is folded away somewhere he has not looked.

The html-plan community plugin handles this on the page it generates. The plan is a tree that opens one level at a time, and every decision in it has a number. A button at the bottom of the page carries a label such as "3 to answer". Pressing it goes to the next decision that the reader has not yet opened.

Olu therefore does not need to search each branch by hand. He presses the button, deals with the numbered decision it brings him to, and presses it again for the next unopened one. After that he presses **Respond** and pastes the answer back to Claude.